Writing a grant application or answering a request for proposals can fail in ways that cost a wasted evening, a bid that could have been won, or legal risk for the organization. Anthropic collects these failure modes, every one paired with a bad example and a good example, in a gotchas reference file. That file is part of grant-rfp-writer, a skill in the small-business plugin that Anthropic publishes in its GitHub repository anthropics/knowledge-work-plugins.